**Q: Efficacy trial. What qualifies as an acceptable primary endpoint under the anthropics/healthcare clinical-trial-protocol template?**

For a trial designed to establish efficacy, the NIH/FDA clinical protocol template in the clinical-trial-protocol skill gives two routes. The primary endpoint should either measure a clinically meaningful therapeutic effect, or it should have demonstrated ability to predict clinical benefit. The primary endpoint is the measurement or observation on which the conclusion that the study met its objective rests. This standard appears in the Primary row of the Section 3 (Objectives and Endpoints) table, in the Justification for Endpoints column, where the protocol writer is also asked to explain briefly why the endpoint was chosen.